Picture a Rust service where a request handler and a background job both talk to the Claude API. They should not each construct their own client: the recommended pattern in Anthropic's beta Rust SDK is to build one and hand out clones. How you build that one depends on the key. To pass the key explicitly, call `Client::new(key)`. To create the client with no arguments, call `Client::from_env()?`.